**We already have a load balancer doing TLS. Is the `acme` block still required for SPIRE's discovery provider?**

No, a load balancer that terminates TLS is one of two accepted setups. The SPIRE OIDC Discovery Provider publishes the discovery document and the JWKS (the trust domain's signing keys) that Anthropic reads when validating tokens for Claude API Workload Identity Federation. It serves them over HTTPS, and TLS can end at either place:

- At a load balancer placed in front of the provider, as in your case.
- At the provider itself, using its built-in ACME support.

Teams that pick the second route add this to the provider's configuration:

```text oidc-discovery-provider.conf
acme {
    email        = "platform@example.com"
    tos_accepted = true
}
```